**True or false? Five claims about Managed Agents workflow runs**

These claims concern dynamic workflows, a beta feature of Claude Managed Agents (header `managed-agents-2026-04-01`). A workflow run is the execution of a program that an agent writes to run many agents in session threads.

**"My client can send an event that ends a run."** False. No client event does that, although archiving the session can. Stopping one of the run's threads by ID is also unavailable, and so is archiving one while the run is open.

**"A finished run's token usage can still be totaled."** True. The session's thread list includes archived threads, whose status is `terminated`. Page through it by passing `next_page` as `page` until it is `null` or missing, keep the threads with the run's `workflow_run_id`, skip those without `usage`, and sum the token counts. Summing `list_cost` omits session runtime, and each figure is rounded separately.

**"Listing events every second is a good way to track progress."** False. Retrieving or listing the session, its threads and their events uses up the read limit for Managed Agents endpoints. Follow the session's event stream instead.

**"Raising the budget always resumes paused runs."** False. Raising or removing it resumes the runs that the budget paused, but not those an interrupt also paused. If the session's usage includes a model with no list price, only removing the budget resumes them. Meanwhile the lifetime keeps passing, and a paused run can end with `timeout_error`.

**"A phase name that looks cut off is a bug in my parser."** Probably false. The server trims the `name` of a run or phase to 64 characters and its `description` to 256.